Two developers at a small scheduling company are planning their submission to the Claude connectors directory, and one asks whether they have to hand somebody a login before their MCP server can be listed.

That depends on the kind of listing. A Community listing requires no test account at all. Verified review is different, because it includes a hands-on test of the connector. If the connector needs sign-in, a reviewer sends the developer an email asking for test access.

Their scheduling connector makes users sign in, and they are aiming for Verified review. They prepare a test or sandbox account with sample data ahead of time and wait for the reviewer's email. They leave the credentials out of the developer portal. Had they chosen a Community listing, they could have skipped the account.